Before a site's floor layout is recorded in Claude for Manufacturing, a person has to confirm each machine. Once that is done, the `daily-production-report` skill writes the layout during its setup turn, and no other skill in the plugin writes it. The shape comes from `shared/contracts/floor-layout.md`. The result serves the morning report's floor view and appears in the plant's config profile under an optional heading, `### Floor layout - <site>`.